**Decision Guide: Choosing a Common Room Feature for a Known Account or Contact**

The Claude marketplace on claude.com lists a plugin called Common Room. Its listing says that it turns Common Room into a go-to-market (GTM) copilot for account and contact research, call preparation, and personalized outreach by email, LinkedIn, and phone. Each of those three jobs has a matching feature, and the choice depends on what you need next.

**You need to understand an account or a person.** Choose Account & Contact Research. It can look up any account or contact, and it shows:
- buying signals
- activity history
- scores
- CRM (customer relationship management) data
- enrichment from RoomieAI and Spark

**You have a meeting coming up.** Call Prep fits this case. Before the meeting, it assembles a company snapshot, profiles of the attendees, recent signals, and talking points.

**You need to write to someone or phone them.** Use Compose Outreach. It drafts in three formats, which are emails, call scripts, and LinkedIn messages, and it grounds those drafts in the contact's real activity and signals.

One case can look ambiguous because two of these features touch spoken conversations. If you want a script for phone outreach, that is a Compose Outreach output. If you want talking points delivered alongside attendee profiles and a snapshot of the company, those come from Call Prep.